**Q: I assumed Zoom resends a webhook whenever my endpoint answers with anything other than a 2xx. True?**

No, the retry conditions are narrower than that. The Zoom plugin's webhook server example, in the `partner-built` folder of anthropics/knowledge-work-plugins, states that Zoom retries in two cases: HTTP status codes of 500 or above, and network errors such as connection refused or timeout. It lists three ranges for which Zoom makes no retry: 200-299 (success), 300-399 (redirects) and 400-499 (client errors). By those rules, a delivery that your endpoint answers with 401 is not sent again, while one answered with 500 is.